Finding the right documents and writing a correct answer are measured independently in the July 2024 Claude Cookbook guide to retrieval augmented generation. For answers, the guide collects two values, an overall end-to-end accuracy and per-question results, from `evaluate_end_to_end`. For retrieval it collects seven: average precision, average recall, average MRR (Mean Reciprocal Rank), F1, and three lists holding each question's precision, recall and MRR. At Level 3, those seven come from this Python call to `evaluate_retrieval`:

```python
evaluate_retrieval(retrieve_advanced, eval_data, level_three_db)
```